Live command execution is one of the capabilities of the Fusion MCP server, which joins Claude to a live Autodesk Fusion session. It means that Fusion operations can be executed without the user leaving Claude. Examples of such operations are creating primitives, applying modifications, and querying design data.